A freelance web developer wants to work on a redesign, a bug fix and an experiment in the same project at once, each on a separate branch, without keeping three unrelated copies of the repository. Git worktrees fit this need, and "The Claude Code guide for startups" (August 20, 2026) illustrates them under its rule "Build for rebuilding." The arrangement is one repository with one object store and several checkouts that can be worked in simultaneously. Each linked worktree is an ordinary directory with its own checked-out branch. In the guide's illustration there are three checkouts, and all three share the single `.git` object store inside `acme-web`. The developer's redesign, fix and experiment could therefore each live in their own directory and branch while sharing one store.